**What is the testdino-manual-runs skill for?**

It is a skill in the TestDino plugin, which is kept in the anthropics/claude-plugins-community repository on GitHub. Its job is manual test execution in TestDino: managing a manual execution run, or updating the results of individual test cases inside that run.

Concretely, it covers listing runs, creating runs for a release, inspecting a run, assigning cases, and marking case results as passed, failed, blocked, skipped, retest or untested. Requests that fit it include "list manual runs for a release", "show all test cases in run RUN-12" and "mark TC-156 as passed in RUN-12". Counter-style IDs such as RUN-12 for a run and TC-156 for a case are accepted.